**Gathering receivables in the invoice-chase skill**

The invoice-chase skill belongs to Anthropic's Small Business plugin, published in the anthropics/knowledge-work-plugins repository on GitHub. Before it can draft a payment reminder, it needs accounts-receivable (AR) data, the record of who owes the business money. Eight systems can supply it: MYOB, NetSuite, QuickBooks, Xero, Zoho Books, PayPal, Stripe and Airwallex.

No ledger is favored over another. The skill treats accounting ledgers as peers, so whichever one is connected becomes the AR source. When two are connected, Claude is told to ask the owner which holds the invoices and to name it.

Each system contributes something slightly different. NetSuite provides AR aging through reports and SuiteQL. QuickBooks has an AR aging report with invoice dates, due dates and days outstanding. Xero returns aged receivables by contact through `get_aged_receivables`, with invoice detail. MYOB gives per-customer outstanding balances with at-risk flags and standard payment terms; it is read-only, holds three financial years of history and cannot send reminders, so a reminder built on MYOB data routes to the mail connector or comes back as copy. Among the payment processors, PayPal supplies invoices and settlement timing, while Stripe supplies overdue invoices and failed subscription charges and is pulled whenever it is connected.

Drawing on several systems creates overlap, because one invoice can exist in both the ledger and the processor. The skill's rule is to pull from every connected source and then deduplicate. Records are matched on customer plus amount plus date, and the ledger's version is preferred because it is what the owner's books say.